# A Law School Clinic Semester with the legal-clinic Plugin: A Timeline

The legal-clinic plugin in Anthropic's Claude for Legal repository (anthropics/claude-for-legal) has commands for each stage of a law school clinic's term. Everything it produces is a draft for attorney review and is not legal advice.

**Before students arrive.** The professor runs `/legal-clinic:cold-start-interview`, the setup interview, which captures the clinic's practice areas, jurisdiction and supervision style. Next comes `/legal-clinic:build-guide`, which produces the professor's practice-area guide. That guide covers intake, pedagogy posture and review gates.

**Start of term.** Students are onboarded for the semester through `/legal-clinic:ramp`, which includes practice exercises.

**As clients come in.** `/legal-clinic:client-intake` runs a structured intake and spots issues across practice areas. A communication with a client is recorded with `/legal-clinic:client-comms-log`, which keeps an append-only record for each case, so entries are added and earlier ones stay in place. Routine correspondence comes from templates through `/legal-clinic:client-letter`, which draws on two skills, client-letter and plain-language-letters.

**Throughout the term.** Case deadlines are tracked by `/legal-clinic:deadlines`, whose warnings are malpractice-aware. When someone needs an update, `/legal-clinic:status` reports where the case stands for one of three audiences: client, professor or court-ready. If the clinic has formal supervision, the professor works from `/legal-clinic:supervisor-review-queue`, the professor's review queue.

**End of term.** `/legal-clinic:semester-handoff` writes the end-of-semester case handoff memos.